`prepare` and `verify-sandbox` are the two proofs around sandbox creation in openshell-policy, a Claude Managed Agents reference on NVIDIA OpenShell. Both use base plus ceiling as the boundary, the ceiling being the most network access a kind of agent may ever hold. `prepare` runs before creation on base plus starting grants; if it fails, no sandbox is made and the session waits on its first tool call. `verify-sandbox` runs just after creation on the policy the gateway reports, which a gateway-wide policy or a provider could have added to. On failure no worker runs and the sandbox is stopped, as another would come out the same.